**How can Claude remember things from one conversation to the next?**

*I'm new to the Claude API. Each conversation seems to start from zero. Is there a built-in way for Claude to keep notes for later?*

Yes, the memory tool covers this. It gives Claude a directory of memory files where it can store information and retrieve it across conversations. Claude can create a file, read it, update it, and delete it, and those files persist between sessions. Over time Claude builds up knowledge in them, and that knowledge doesn't all have to sit in the context window at once. The tool works with all Claude 4 and later models. It runs client-side, meaning Claude asks for each file operation and your application carries it out.